**Isn't IP allowlisting just an API-key thing for developers? Our company uses Claude Enterprise, where people mostly sign in to apps.**

A Claude Enterprise organization has an IP allowlist of its own, available in beta. It permits access to the apps that it covers only from the IP ranges you specify. If a user's sign-in is stolen, an attacker has a much harder time using it.

Owners and primary owners are the roles that can set the list up. It covers the entire organization, and that includes owners, so the person who configures the list is subject to it like every other member.